**Glossary: keys and scopes in the Claude Compliance API**

**Scope.** A permission carried by a key, such as `read:compliance_activities`. An existing key reveals its scopes through three signals: its prefix, the settings UI, and the wording of a 403 `Missing required scopes` error.

**Enterprise Admin API key.** Any key whose secret begins with `sk-ant-api01-`. It holds the scopes that were selected when it was created.

**Compliance Access Key.** The name for an Enterprise Admin API key when every scope on it is a Compliance API scope. It has no built-in expiry and works until someone deletes it. To view its scopes or delete it, open the API settings page in claude.ai (**API** under **Organization settings**, at `claude.ai/admin-settings/api-access`) and go to **Keys**, where the **Scopes** column lists what each key holds.

**Console Admin API key.** A key beginning with `sk-ant-admin01-`. It offers no selectable scopes; the time of its creation decides which ones it receives. These keys are listed and deleted on the Admin keys page of the Claude Console, `platform.claude.com/keys/admin-keys`.

**`permission_error`.** The `error.type` that accompanies HTTP 403 when a call needs a scope the key does not hold:

```json
{
  "error": {
    "type": "permission_error",
    "message": "Missing required scopes. Got: ['read:compliance_activities'] Needed one of: ['read:compliance_user_data', 'read:org_audit']"
  }
}
```

**`Got:`.** The part of that message listing the scopes on the calling key. In the example, the key can read the Activity Feed.

**`Needed one of:`.** The part listing the scopes the endpoint accepts. Delete endpoints word it differently and write `Needed: [...]`, so a parser for these messages has to handle both forms.